**I assumed an MCP server has to be hosted remotely and reached over the network. Is that how most people run it?**

Remote hosting isn't required, and it isn't the most common arrangement. The most common Model Context Protocol (MCP) setup puts the MCP client and the MCP server on the same machine, where they communicate through standard input/output. For example, your application's server holds the MCP client, its bridge to the tools, and that client talks in both directions with a GitHub MCP server running locally. Network connections such as HTTP and WebSockets are also possible, because MCP is transport agnostic, meaning the client and server can communicate over different protocols.